# Decision guide: which Claude memory action fits your goal

Memory can be transferred between Claude and other AI providers, by importing it into Claude or by exporting it for backup or migration. The Settings paths below are for the new memory experience, Claude's improved version of memory from chats.

**You are switching to Claude from another AI provider.** Use the built-in import flow. It is available on Free, Pro, Max, Ultra, Team, and Enterprise plans on the web and in Claude Desktop, and it is experimental, so imported memories may not always be incorporated.

**You want your own record of what the other provider stored.** Ask that service to export the memory as a Markdown file and save it. This option depends on the service being able to generate files.

**You want Claude to remember one specific thing.** Add it directly. Select "Manage" next to **Your memory** in **Settings > Your Claude** (or open **Settings > Memory** in the older Settings layout) and use the box labeled "Tell Claude what to change or remove." You can instead ask Claude in chat.

**You want to read what Claude has stored about you.** The same Settings location shows your memory exactly how Claude sees it. From a chat, send "Write out your memories of me verbatim, exactly as they appear in your memory."

**You want a backup, or you are taking your Claude memory to another AI service.** Display the memory in either of those two ways, copy it, and paste it into a local file on your computer.